**Do you have to rerun setup to fix an MCP tunnel value?**

Rerunning the setup component isn't part of every fix for a wrong domain or ID on a Claude Enterprise MCP tunnel. If the server certificate is your own, setup stays out of the deployment of the corrected value. Teams that created their install through `kubectl apply` are always in this group, since such an install can only be on the own-server-certificate option. Research preview tunnels need release 3.0.0 or later for these correction steps.